Checking opening hours for forty restaurants is slow when pages are handled in sequence, so the developer of a city food guide goes hunting for a setting that would let her agent's browser actions overlap.

No such setting exists. In Anthropic's Python and TypeScript SDKs, a browser toolset or a computer toolset (both in beta) runs its calls one at a time, and this can't be turned off.

The tool runner, the SDK's agentic loop, has an option that sounds related: `run_tools_eagerly=True` in Python, `runToolsEagerly: true` in TypeScript. Its effect is that a call can start before Claude's response ends. Calls on the same toolset still run one after another, so she should estimate the job's duration with sequential calls in mind.